A head of research knows many readers stop after the first page of a results note, and he wants to know what a last check should confirm there and in the forecasts. In Anthropic's anthropics/financial-services repository, the earnings-analysis skill's "5-Minute Final Review" answers with specific questions. For page 1, it asks whether the rating is clear, the price target updated and the key takeaways compelling. For numbers, the reported results must match the company's press release exactly. For estimates, old vs. new figures must be clearly shown and the changes explained. For timeliness, it asks whether the report is being published within 48 hours of earnings. These are four of the review's eight items, run before the report goes to the user.